**Timing of the Claude Managed Agents access check**

The access check for Claude Managed Agents runs at one moment on Claude Models on Google Cloud (Anthropic managed), the Claude API that Anthropic runs and customers reach through a Google Cloud project. That moment is the creation of a session or a deployment. Nothing checks the creator's access again while the session or deployment is running. As a result, taking away a user's or service account's Google Cloud permissions leaves the agent work that the identity already started in operation, and that work has to be stopped directly.